**Two ways to send a scheduled alert in Zoom Team Chat: a comparison**

The Zoom plugin is a partner-built Claude plugin for planning, building and debugging Zoom integrations, kept in Anthropic's knowledge-work-plugins GitHub repository. Its team-chat skill includes an example on scheduled alerts, meaning messages sent into Zoom Team Chat on a timetable. The example names two common approaches, and they differ mainly in whose identity sends the alert.

| | Team Chat API | Chatbot API |
|---|---|---|
| Sends as | a user | a bot |
| What starts the run | a cron trigger | a cron trigger |
| Token step | refresh the user token | request a bot token |
| What goes out | a message to a channel | a message card |

Both routes begin identically. A cron job, which is a task that a scheduler runs at set times, fires and starts the work. From there the paths split.

On the Team Chat API route, the job acts on behalf of a user. According to the skill, its second step is to refresh that user's token, and its third is to send a message to a channel.

On the Chatbot API route, the job acts as a bot. Its second step is a request for a bot token rather than a refresh of a user token, and its third is sending a message card.

In each case the token step sits between the trigger and the send, so a run obtains its credential before anything is posted.